**Agent Skills: three request parts that work together**

Agent Skills extend Claude with specialized expertise for tasks such as creating documents. In the Claude Messages API, a request that uses one combines three parts. The `model` must support the code execution tool. The Skill is named in `container.skills`. The code execution tool is enabled in `tools`, since Skills require code execution. This Python SDK call, where `client` is an SDK client, has all three:

```python
response = client.messages.create(
    model="claude-opus-5-6",
    max_tokens=16000,
    container={
        "skills": [{"type": "anthropic", "skill_id": "pdf", "version": "latest"}]
    },
    messages=[{"role": "user", "content": "Generate a PDF invoice template"}],
    tools=[{"type": "code_execution_20260521", "name": "code_execution"}],
)
```